Project deletion under Claude Enterprise custom data retention removes more than the project itself. When a project reaches the end of its retention period, the project is deleted along with any chats and artifacts within it. The period is counted from the project's last update, such as a new chat or a knowledge base change, and the deleted data cannot be recovered.